Field technicians use a wind-turbine inspection assistant that syncs chats between a tablet and a server. The merge step removes blocks that look like duplicates, including blocks with no text. One merged chat gets a 400 `invalid_request_error` from the Claude API:

```text
messages.{i}.content.{j}: `thinking` or `redacted_thinking` blocks in the latest assistant message cannot be modified. These blocks must remain as they were in the original response.
```

The error means that a thinking block, which carries Claude's reasoning, was edited, reordered, or dropped from a run of blocks. Although the message says `latest`, the affected block can be in any assistant turn, so an early turn that the merge touched is as likely a suspect as the newest one.

Exclude assistant turns from the merge's cleanup. Send each one back exactly as it came, in its original order, and keep its `redacted_thinking` blocks too.